**There are several `mcp-client-...` headers. Are they add-ons that I stack up to get every MCP feature?**

They don't stack. The MCP connector is the beta Messages API feature for reaching remote Model Context Protocol servers, and every one of its beta headers begins with `mcp-client`. Each header turns on a different version of the connector, so they are alternatives to choose between.

Pick a single MCP beta header that your platform accepts and put it in the `anthropic-beta` HTTP header. The choices include `mcp-client-2026-11-21`, `mcp-client-2026-09-15` and `mcp-client-2025-11-20`. The limit of one applies to the MCP headers only: beta names for other features can go alongside it in the same request, separated by commas.